"Can we get it back?" asks an analyst at a sports-statistics company. A file that the team's report builder fetched last month through Claude's Compliance API now returns a 404 whose message names the resource type, and the developer is tempted to retry every hour.

Retrying is unlikely to help. Compliance API deletes are permanent, so when a previously known ID returns a 404 that names the resource or its type, the content has usually been removed. A Compliance API delete call or a retention policy removed it, or, for a file or artifact, a user deleted its chat in claude.ai.

The builder should drop the ID from its queue after ruling out the exceptions. One matters here: for a file in the new projects experience, an ID from before the last save usually returns 404 while the file remains.